Sales call transcripts and brand documents are handled by different agents in the Claude marketplace's Brand Voice plugin. Pulling voice attributes, messaging, terminology and examples out of brand documents is the work of document-analysis. Drawing tone variations, messaging effectiveness and brand voice patterns from call transcripts is assigned to a separate agent, conversation-analysis.